**Q: We're about to set `disableNonessentialServices` to `true` on our Claude Desktop 3P fleet. I assume that means the pages Claude builds won't open anymore?**

They mostly keep working. In Claude Desktop on third-party (3P), HTML files that Claude creates in the Claude tab still open in the app as working pages with that key on. From version 20.3155.0, React files created in the Claude tab open as working pages too, and the app shows them without Anthropic's preview page.

Users will notice other changes. Connectors and websites get generic icons, and videos in slide decks don't play. Where a connector would have displayed an MCP App widget, the conversation shows "There was a problem displaying content from" followed by the connector's name.